Nothing is applied when the Anthropic Terraform provider is tested for breaking changes, and the test is carried out offline. The provider is built from both the target branch and the changed code, and configurations go through Terraform's validate and plan under each build, with no apply. This offline check is tfcompat, which the `breaking-changes` CI job in anthropics/terraform-provider-anthropic runs on every pull request.